**Q: Calling the Claude API directly. Which models accept a task budget?**

Fifteen models support task budgets (beta, Messages API) on the Claude API. Grouped by family, they are:

- **Fable:** Claude Fable 5.2, Claude Fable 5.1, Claude Fable 5
- **Mythos:** Claude Mythos 5.2, Claude Mythos 5.1, Claude Mythos 5, Claude Mythos Preview
- **Opus:** Claude Opus 5.6, Claude Opus 5.5, Claude Opus 5, Claude Opus 4.8, Claude Opus 4.7
- **Sonnet:** Claude Sonnet 5.6, Claude Sonnet 5.5
- **Haiku:** Claude Haiku 5.5

A task budget is an advisory token total for a full agentic loop. With any of these models, set it in `output_config.task_budget` and send the `task-budgets-2026-03-13` beta header.